An agent loop that shortens old turns to save space, then replays the whole conversation to `claude-sonnet-5-6` with the model's earlier thinking blocks included, may get a 400 error back. Shortening a turn edits it, and on Claude Sonnet 5.6 an edited history combined with returned thinking blocks (the reasoning content from previous responses) can cause the request to be rejected. Developers who hit this failure, or who plan to modify history before resending it, will find the reason at https://platform.claude.com/docs/en/build-with-claude/preserved-thinking. Claude Platform calls the topic "Preserved thinking."